**Q: I see `createMemoryState()` in `src/bot.ts` of the Chat SDK × Managed Agents quickstart. My reading is that it's only SDK bookkeeping and no chat content is kept on the server. Right?**

Right. The server in this quickstart stores no conversations. `createMemoryState()` holds only Chat SDK internals, namely message deduplication and locks. A second setting keeps message text out of that state as well:

```ts
persistMessageHistory: false
```

It stops the web adapter from caching message bodies there. The transcript exists in two other places: the browser holds the live copy while you chat, and the Claude Managed Agents session holds the durable one.